Stay or leave is the choice a Java stream loop faces each time a Claude Managed Agents session reports that it is idle. The loop stays when the session is waiting for the client to act, for instance on a paused tool call, and it may leave otherwise. The stop reason on the idle event settles the matter, and the Anthropic Java SDK's beta API tests it with `isRequiresAction()`.

```java
for (var event : stream) { // SDK 3.3.0+
    if (event.isSessionStatusIdle()
            && !event.asSessionStatusIdle().stopReason().isRequiresAction()) {
        break; // false: free to stop; true: keep streaming
    }
}
```